**Where email context and open time slots come from**

Some skills in Anthropic's Small Business plugin depend on email context or on finding open time slots. Connecting a CRM does not cover those needs, whether the business's single CRM of record is Zoho CRM, HubSpot, Salesforce or Monday.com. Under the plugin's CRM-of-record reference, kept at `small-business/shared/crm-of-record.md` in the knowledge-work-plugins repository, a skill with either requirement still needs Gmail and Calendar.